Chidi is porting Model Context Protocol (MCP) types into his company's internal validation library. For the request parameters that can carry input responses and a piece of request state, he guessed that those two items were mandatory and that the metadata could be skipped. He has it backwards.

The type is `InputResponseRequestParams` in the MCP 2026-07-28 schema:

```ts
interface InputResponseRequestParams {
  _meta: RequestMetaObject;
  inputResponses?: InputResponses;
  requestState?: string;
}
```

The one required field is `_meta`, a `RequestMetaObject`, which the type inherits from `RequestParams`. A `_meta` field is where clients and servers attach additional metadata to their interactions. The other two fields are optional: `inputResponses` has the type `InputResponses`, and `requestState` is a string. Chidi updates his validator to demand `_meta` and to accept parameters that omit either or both of the others.